A drone surveying company is retiring one cluster, and its certificate notes have gaps. One surviving cluster is midway through switching authorities, and another returns a blank when asked for its fingerprint.

Neither gap can stay empty. Before you remove one install of a Claude Enterprise MCP tunnel, you record the certificate authority (CA) fingerprint of each install, and unusual states add entries to that record:

- For an install partway through a CA replacement, record the old CA's fingerprint from your own records, together with any new fingerprint that the command prints.
- Record a CA that is still served after a return to the old CA.
- Record a CA that is still served by an install that prints nothing.

A complete record protects the surveyors later, since requests fail immediately on any install whose CA gets revoked while in use.